A script that prints a trace link after creating a Claude Managed Agents session (beta `managed-agents-2026-04-01`) needs two values. The first is the session ID from the `POST /v1/sessions` response, such as `sesn_abc123`, which ends the URL. The second is the workspace of the API key. A key in the Default workspace uses the word `default`, giving `https://platform.claude.com/workspaces/default/agents/sessions/sesn_abc123`. A key from another workspace needs its workspace ID in the position after `/workspaces/`.